Suppose the credential used in a testing environment for the Claude API is compromised. An organization can shut off only that use case and contain the damage, provided development and production run on different credentials. The same arrangement makes it possible to match usage to each internal use case. The practice behind both outcomes is using separate API keys for different purposes, which is advised if possible.